**Q: I'm an Azure admin and was told to "get the HIPAA configuration" on the subscription where we run Claude in Microsoft Foundry. Where does that request go, and what should I read first?**

Send it to your Anthropic account team, which is the channel for requesting the HIPAA configuration on an Azure subscription. For reading, use the HIPAA Implementation Guide at https://trust.anthropic.com/resources, which lists the requirements and the features that are covered.

The configuration is one part of HIPAA readiness, the arrangement for handling protected health information (PHI). Claude in Microsoft Foundry also requires a Business Associate Agreement (BAA) with Anthropic, and deployments hosted on Azure need a BAA with Microsoft too. Claude Code through Foundry is excluded from HIPAA readiness, so those sessions must not contain PHI.